**Three next steps for a working MCP server**

Offering tools to people on claude.ai, packaging a server inside a plugin, and exposing a product's own tools to Claude can all begin from the same place: a working MCP server, meaning a program that supplies Claude with callable tools. The single-tool JavaScript server built in the "Build your first MCP server for Claude" quickstart is such a starting point. Hosting serves claude.ai users, wrapping yields a plugin, and extending the server gives Claude the product's real tools.